The success criteria in the Task 5 (Report Assembly) reference of the initiating-coverage skill, in Anthropic's anthropics/financial-services repository, begin with length. The initiation report should run 30-50 pages, with 30 as the minimum, and 10,000-15,000 words, with 10,000 as the minimum. It should contain 25-35 embedded charts and 12-20 tables. The format is DOCX, a Word document, and not markdown, and no markdown syntax may be visible in the finished report.